A catering manager is pricing a wedding. The couple's request sits in her email, the proposal is a document, the costs are in a spreadsheet, and the menu pitch is a slide deck. She is tired of explaining the same job again every time she switches windows.

Claude for Microsoft 365, Anthropic's product that puts Claude inside Excel, PowerPoint, Word, and Outlook, addresses this with one conversation across all four apps. Context carries from Outlook to Word to Excel to PowerPoint, so what she discussed while reading the email is still available when she reaches the deck. Anthropic's wording is "Start in your inbox, end in the deck. It remembers everything in between." Anthropic also says that when one thing is changed, every open file catches up. That claim is about files that are open, so she would keep the proposal, spreadsheet, and deck open together.